"Updated, but nothing differs," reads the alert that a film-festival ticketing team keeps getting from its diff tool. Each time, someone had reworded a URL path limit on a site that Claude uses from Slack.

The tool is working with all the data it has. A Claude Tag rule event in the Activity Feed reports a domain entry's path patterns only as a number, in `path_pattern_count`, and never includes their text. Going from two patterns to three changes that number. Rewriting one of two patterns leaves it at two, so the `ccr_agent_proxy_rule_updated` event can look identical to the previous event with the same `rule_id`.

The team can change the alert to say that path text may have been edited, and read the domain entry to see the current wording. The Claude Tag API is a beta open to Claude Enterprise organizations only.